**How a restricted feature looks to a Claude Enterprise member**

To confirm that a restriction works in Claude Enterprise, an admin logs in as, or asks, a member who should not have a given feature such as Cowork. If none of that member's custom roles (the organization-defined roles that grant capabilities) includes it, the feature should be greyed out. The text shown with it reads "Contact your admin to request access to this feature."